At a law firm, a developer maintains the billing system, and the partners want the Claude work done in each claude.ai project assigned to its client-matter number. They also keep asking which projects are the expensive ones.

Reports by project and project tag in the Usage and Cost Analytics API suit both requests. A project tag is a key and value placed on a claude.ai project, and it can hold the matter number. The reports are in beta (header `analytics-usage-cost-2026-08-24`) and serve only Claude Enterprise organizations. They fit four jobs:

* Charging project work back to a cost center, a client-matter number, or another code
* Finding which projects cost the most
* Getting numbers for only one project or one code
* Loading each project's usage and cost into your own systems

The developer groups a cost report by `claude_project_id` and the matter tag, then loads the rows into the billing system.